**SuperMe: a connector for asking experienced people**

SuperMe is a connector listed in the Claude marketplace, where it can be added to Claude. Its listing sums up the purpose in one line: "Ask people who've been there, get multiple perspectives, and make better decisions about your work."

Two audiences are named in that listing. The first is builders who need to think a problem through with people who have done it before. The second is the people who hold that experience. For them, SuperMe presents itself as a way to let their work speak for itself, so that what they know turns into reputation without self-promotion.

The listing also describes what a user can do once SuperMe is in Claude. The starting point is a business question, which is used to find the people with the most experience on that particular problem. The user then gets instant perspectives that, by SuperMe's account, are grounded in those people's work. Because several perspectives come back, the answers can be compared with one another. From there the user can go deeper, either with the whole group or with individual profiles.

The two audiences meet in this process. A builder supplies the question, and the experienced people's work is the basis for the perspectives that the builder receives. SuperMe describes the overall result as bringing the people and knowledge a user trusts into the tools where that user already works.